A contractor is extending a retailer's merchant assistant, but the warehouse system it should talk to has not been built. How much must be written, and can anything run yet? The `/add-commerce-flow` command in the commerce-builder plugin (anthropics/commerce-agents) distinguishes two kinds of project when it wires a flow's tools.

A Python project imports the registry and executor, so wiring means only implementing the backend methods behind the tools. A ported project has more to do: it also ports the tool contracts from `shopping-agent/core/shopping_agent/tools/registry.py` or `merchant-agent/core/merchant_agent/tools/registry.py`, and the handlers from the role's `executor.py`.

The missing warehouse does not block the work. A method whose system is missing becomes a typed stub, following the wiring table in `/scaffold-commerce-agent`, so the flow runs against stubs first.